Explore, a beta page on the web and in the Claude desktop app where coworkers browse shared artifacts, doubles as a source of ideas. If it is available in your region and your organization, you can look through it for inspiration and make your own version of any Claude artifact you like there.